At Malik's company, programs on Mac and Linux workstations are started through an in-house launch tool. He maintains that tool and wants the processes Claude Code starts in the background to go through it too.

The Claude Code setting for this is `processWrapper`. It runs Claude Code's background processes through a corporate launcher, and it applies on macOS and Linux.

The key can be set in two places only: user settings, which is the file `~/.claude/settings.json`, and managed settings, which is what the organization deploys. Malik can try it in his own user file, then roll it out to everyone through managed settings. Committing it to a repository's `.claude/settings.json` or adding it to `.claude/settings.local.json` is not an option, since project and local files are outside its scope.